A roofing contractor's materials estimator on Claude Haiku 4.5 makes a dozen lookups per job: pitch, shingle coverage, flashing, supplier prices. The developer wants more room for reasoning across the whole job but has always kept the reasoning allowance under the output limit, believing the order can never be reversed.

That rule holds for plain manual extended thinking on the Claude API, the legacy mode set with `type: "enabled"`. There, `budget_tokens` must be less than `max_tokens`, which leaves room for the response.

Interleaved thinking, where Claude thinks between tool calls, is the exception. The budget then covers all thinking blocks in one assistant turn, and a turn is a whole tool-use loop, so `budget_tokens` can exceed `max_tokens`. On Claude Haiku 4.5, a beta header turns interleaving on. These Python arguments go to `client.beta.messages.create`:

```python
model="claude-haiku-4-5-20251001",
max_tokens=16000,
thinking={"type": "enabled", "budget_tokens": 24000},
betas=["interleaved-thinking-2025-05-14"],
```

The budget is a target, not a strict cap.